**Q: I'm new to this and don't know which cost tricks apply to my app. Can a tool look at my code and tell me?**

Claude Code has a skill for that. The `/claude-api` skill carries current Claude API documentation and can wire the right cost levers, such as prompt caching or batching, into your code. For spend specifically, run this in Claude Code:

```
/claude-api cost-optimize
```

It profiles where your spend goes and proposes cost levers one change at a time. Keep an eval of your own alongside it, since you need a pass rate to tell whether each change saved money or lowered quality.